# Resend, wait, or fix: choosing the next step after a Claude Enterprise sign-out call

The status returned by `POST /v1/organizations/users/{user_id}/sign_out`, a beta Admin API endpoint for Claude Enterprise, points to one of three actions.

## Resend

**503.** A service that the request needs is temporarily unavailable. Progress isn't lost, because whatever the request already ended stays ended. Sending it again ends the rest.

**200, when you doubt the outcome.** The sign-out completed, and repeating it is safe. A request that finds nothing left to end returns 200 again. If the person has gained a session, a trusted device, or an OAuth token since the first request, the second one ends it.

## Wait, then resend

**429.** Your organization is over the rate limit that Admin API endpoints share. Sign-out has no separate limit, so other Admin API traffic from the organization counts against the same limit. The `retry-after` header says when to try again.

## Fix something first

| Response | Cause | What to check |
| --- | --- | --- |
| 400 | The `anthropic-beta` value is missing | Send `anthropic-beta: admin-user-sign-out-2026-10-08`, which the message names |
| 400 | The path `id` doesn't start with `user_` | Pass the member's `id` from `GET /v1/organizations/users` |
| 403 | The key lacks `write:members` | Use a key with that scope |
| 404 | No member with that ID is in the organization | Confirm the ID and which organization the key belongs to |

A 400 with the error code `organization_not_enrolled_in_beta` is different: it says the endpoint isn't available to your organization, so editing the path or the header isn't the remedy. The SDK and the `ant` CLI send the beta header for you, so a missing header points to a request sent directly over HTTP.